**Billable code execution features and Message Batches: billed to you**

Billable code execution features and Message Batches share a restriction in Claude Platform linked billing (beta): neither can bill a customer. A Claude API request that bills a customer and uses billable code execution features returns `400 invalid_request_error`, so send it as your operator service account, billed to you. A batched request that bills a customer produces an `errored` result with `invalid_request_error`, so send that one billed to you as well. Neither fix works for an organization that Anthropic has limited to billing customers.